After a deploy, a music-theory tutor's reused-token count drops to zero mid-lesson. Its developer reasons that zero must mean the very first line of the prompt changed, and searches there in vain.

The Claude API's `usage` fields cannot point to a location. With prompt caching, reads land only at positions where an earlier request wrote a breakpoint (a `cache_control` marker), so `cache_read_input_tokens` simply collapses, often to zero. It says that the prefix broke, not where.

Two tools localize the exact point. A payload diff compares adjacent request bodies with `cache_control` markers stripped; the first divergence in the overlapping region is the break. Cache diagnostics, where the platform has it, compares server-side: every request includes a `diagnostics` object, with `previous_message_id: null` first and the previous response's `id` afterward, and `diagnostics.cache_miss_reason.type` names where the requests diverged.